# Worked Example: Routing a Tutoring Web App Through zoom-general

Suppose a developer is building a tutoring site on Zoom and uses the partner-built Zoom plugin for Claude from Anthropic's knowledge-work-plugins GitHub repository. The plugin's `zoom-general` skill matches scenarios to plugin skills, so each requirement can be routed in turn.

**Requirement 1: schedule lessons.** The backend must schedule, update and delete meetings programmatically. This is Meeting Automation, and `zoom-rest-api` covers it alone. If the design also has to process real-time updates and refresh OAuth tokens safely, the set grows to three skills, in the chain that `zoom-general` gives as an example:

```
zoom-rest-api -> zoom-oauth -> zoom-webhooks
```

The same three skills would serve if the site became a High-Volume Meeting Platform, with distributed meeting creation and event processing handled through retries, queues and reconciliation.

**Requirement 2: show the lesson in the site's own layout.** The lesson is a real Zoom meeting with a custom video UI in a web app. That calls for Meeting SDK Component View, so the skills are `zoom-meeting-sdk-web-component-view` and `zoom-oauth`.

**Requirement 3: check the student's setup first.** The Probe SDK Preflight Readiness Gate adds browser, device and network diagnostics and a readiness policy before a join. It pairs `probe-sdk` with `zoom-meeting-sdk` or `zoom-video-sdk`. These lessons are Meeting SDK joins, so `zoom-meeting-sdk` is the partner here.

**Requirement 4: read the transcript while the lesson runs.** Real-Time Media Streams gives access to live audio, video and transcripts via WebSocket, and it needs `zoom-rtms` plus `zoom-webhooks`.